Under the icd10-cm-skill from Anthropic's Claude for Healthcare plugin, unspecified ICD-10-CM codes (.9, .50, .909) are the default when a clinical note doesn't subtype a condition. The skill gives four examples:

- "Asthma" with no severity: J45.909
- "Psoriatic arthritis" with no subtype: L40.50
- "Type 2 diabetes" with no complication linked in the note: E11.9
- "Hepatitis C" without documented chronicity: B19.20

It stresses that unspecified is the correct code for an undetailed note and is not a fallback or a failure.